Write access in self-hosted Claude Managed Agents is something you grant branch by branch, and it comes with a risk. An agent can force push to any branch that you allow and wipe out its history, and your Git host is the only place that can stop this. Protect important branches on the host. If agents only need to read, grant no branches at all:

```yaml
git:
  allowed_hostnames:
    - github.com
```

This file is read-only because it omits `allowed_push_refs`, the list of branches that agents can push to.